**I hold our analytics key, so I assumed I could see what everyone named their personal skills. Why are those names blank?**

Holding the key does not give you those names. The Claude Enterprise Get Skill Usage endpoint (`GET /v1/organizations/analytics/skills`) withholds the names of members' own skills, whether private or from a personal plugin, from analytics-key holders. On those rows `skill_display_name`, the field for a readable name, is null. One exception applies: if the skill's owner used it from Claude Code or Cowork during the period you requested, the field shows the name which that client reported at the time. Outside that case, expect only the opaque id in `skill_name` for a member's own skill.